Business Websites by Sitelas is a plugin listed in the Claude marketplace. Its listing describes what it does in one line: "Build and run your business website from Claude." The description covers two jobs, building the site in the first place and running it afterwards, and says that both are done from Claude.